Telling pipeline uploads apart from Git synchronizations in Claude Enterprise comes down to the actor on each Compliance API Activity Feed event. A version stored by a Git synchronization is attributed to a `system_actor`. A version or plugin that an API key created with the Plugins API is attributed to an `api_actor` with that key's `apikey_` ID. That key attribution can also be read from the resource itself, in the `created_by` field of the plugins and versions the key made.